**Q: Our system can't be down and developers commit to it constantly. Must we build a modernized copy and switch over at the end, or can we upgrade the live code?**

It depends on the modernization type. Anthropic's guide "How to prepare for AI-driven code modernization projects" says transform modernizations (cross-stack rewrites with fixed behavior, such as COBOL to Java) and reimagine modernizations (anchored in a behavioral spec) build the target alongside the existing system and cut over once complete. An uplift, meaning a same-stack version bump such as C++11 to C++20, has a second option: modernizing in place on the live codebase while development continues. The guide calls this the usual choice when the system cannot be down, or when the codebase changes too quickly to keep a separate modernized copy up to date.